Code comments in a long-lived genealogy app refer to prompts tuned for "Claude 2", "Claude 3" and "Claude 4", with no finer model names. A contractor refactoring the prompts wants background reading and wonders whether such broad labels match any Anthropic document.

They match three. On the Claude Platform "Model cards" page, which lists detailed documentation for Claude models, three documents are titled by generation number rather than by individually named models:

| Document | URL |
|---|---|
| Claude 4 System Card | https://www.anthropic.com/claude-4-system-card |
| Claude 3 Model Card | https://www.anthropic.com/claude-3-model-card |
| Claude 2 Model Card | https://www.anthropic.com/claude-2-model-card |

Each covers the models of its numbered generation. The contractor should copy the wording carefully: the Claude 4 document is a system card and its URL ends in `system-card`, while the Claude 3 and Claude 2 documents are model cards and their URLs end in `model-card`.